A maintainer of an internal library asks Claude to fix a typo in a comment she left on a GitHub issue. Claude can do it, but it stops to ask first, and she wonders what else the connector gained.

In third-party (3P) deployments, Claude Desktop v4.29.0 (2026-10-27) updated the built-in GitHub connector to github-mcp-server v2.0.2. The new tools in it that make changes ask before every call by default. The one she met is `update_issue_comment`.

Three more arrived in toolsets that are off by default:

- `create_repository_ruleset`
- `custom_properties_write`
- `assign_copilot_to_issue_with_intent`

These three also ask before every call by default. For her typo, she approves the `update_issue_comment` call when prompted.